**Exact details plus a clear description**

Exact hex codes, font names and size thresholds are, in Anthropic's account, precise and actionable information that Claude doesn't inherently have. A skill, meaning custom instructions in a SKILL.md file, can supply such details and pair them with a clear description stating what the skill does and when Claude should trigger it. Anthropic's article "How to create Skills" (November 19, 2025) gives these two qualities as the reasons for the strength of its second example, `brand-guidelines`.